**Extending or customizing Claude Code's system prompt in a workflow**

To add an instruction onto the default system prompt, a step using the Claude Code Base Action can append text to it. The README does this for the prompt "Create a database schema":

```yaml
claude_args: |
  --append-system-prompt "After writing code, be sure to code review yourself."
  --allowedTools "Bash(git:*),Read,Glob,Grep"
```

If a custom system prompt is wanted instead, a different flag supplies it. Both are written in the `claude_args` input of `anthropics/claude-code-base-action`: `--append-system-prompt` for appending, `--system-prompt` for a custom prompt.